In a language-tutoring app, the settings screen shows which Claude model is answering. At the moment it prints the raw identifier, and the developer has started a small dictionary that maps identifiers to friendly labels by hand.

The dictionary is unnecessary, because the Claude Models API returns a readable name as part of each model's metadata. In the Anthropic Python SDK, `client.models.retrieve` takes one model ID and fetches that model's record. For Claude Opus 4.8, with `client` as the SDK client:

```python
m = client.models.retrieve("claude-opus-4-8")
m.id             # "claude-opus-4-8"
m.display_name   # "Claude Opus 4.8"
```

The `id` attribute holds the exact string that identifies the model to the Claude API, and `display_name` holds the human-friendly form. The settings screen can show `m.display_name` to learners while the app's code keeps working with `m.id`.